**Is my Claude model name wrong? PHP complains about `$model`**

*Asker:* My script dies with `Unknown named parameter $model`. I assumed I had mistyped the model ID, but `claude-opus-5-6` looks right. Here is the call, using the Anthropic PHP SDK:

```php
$stream = $client->messages->createStream(
    model: 'claude-opus-5-6',
    maxTokens: 64000,
    messages: [['role' => 'user', 'content' => 'Write a limerick']],
);
```

*Expert:* The model ID isn't the cause. That error points to an old SDK install. Versions v0.4.0 and earlier of the Anthropic PHP SDK accepted a single `$params` array, so there is no parameter called `model` for your named argument to match. Streaming calls written with named parameters require v0.5.0 or newer. Upgrade with `composer require "anthropic-ai/sdk"` and keep the call as written.